**Handler crashes reading `output_tokens_details.thinking_tokens` on API-error messages. TypeScript Agent SDK. Why?**

The object you're reading from is `null` on those messages. `output_tokens_details` is the field of the `Usage` type that breaks billed output down by category, and it is `null` on assistant messages that Claude Code synthesizes itself. API-error messages are one example of such a message. Accessing `thinking_tokens` directly then fails, so guard the parent field first:

```typescript
const thinking = (usage: Usage) =>
  usage.output_tokens_details?.thinking_tokens;
```

For real counts, read the result message's `usage` instead, since streamed assistant messages carry only a placeholder for this breakdown. The field requires TypeScript SDK v0.3.228 or later, which bundles Claude Code v2.1.228.